A patient advocate reviewing a draft trial plan asks under what conditions the study would be halted before its scheduled end.

The Section 10.6 guidance of Anthropic's clinical-trial-protocol skill (anthropics/life-sciences repository) sets out three kinds of stopping rules. Safety rules are triggered by excess serious adverse events (SAEs), by specific Grade 4 toxicities, or by deaths exceeding a threshold. The SAE and toxicity limits are template placeholders to be filled in for each study, written as `[threshold-fold increase]` and `>[X]%`.

The futility rule addresses a study with a low probability of achieving its objectives, and it carries a fixed number: conditional power below 20%. The efficacy rule applies when results cross a pre-specified boundary. A data and safety monitoring board (DSMB) evaluates these rules, or the medical monitor does if there is no DSMB.